**The `waiting 3m` line**

A line like `waiting 3m` appears in the peek panel of Claude Code's agent view (`claude agents`, research preview), below any linked pull requests, for a background session that is waiting on you. It states how long the session has been waiting. Don't confuse it with the age at the right edge of the row, which is a different number that counts from when the session started. Open the peek panel with `Space` on the selected row.